`organization_id` is an optional string argument of the `anthropic_beta_plugin_marketplaces` data source in the Anthropic Terraform provider. For a `read:org_audit` or `read:compliance_org_data` key created for all of a parent organization's linked organizations, it names a child organization of that parent to read instead of the organization the key was created in. The value is the organization's UUID or its `org_`-prefixed ID. Anything else returns a 400. A 404 comes back for an organization that is not a child of the key's parent, or one where the Plugins API is not available.